Code review at an event-photography marketplace turns up a bug: a TypeScript deploy tool refers to `client.organization.service_accounts`, a name lifted from a teammate's Python notebook. The lines for identity providers and trust rules, copied from the same notebook, use correct names.

The tool manages Workload Identity Federation (WIF) through the Claude Admin API. Two of the three resources have identical paths in Anthropic's Python and TypeScript SDKs, and one differs in casing:

| Resource | Python | TypeScript |
| --- | --- | --- |
| Service accounts | `client.organization.service_accounts` | `client.organization.serviceAccounts` |
| Federation issuers | `client.organization.federation.issuers` | `client.organization.federation.issuers` |
| Federation rules | `client.organization.federation.rules` | `client.organization.federation.rules` |

Service accounts are non-human identities, issuers are registered OIDC providers, and rules bind an issuer to a service account. The fix is to write `serviceAccounts` in TypeScript. In both languages the SDK sends the `org:admin` access token from `ANTHROPIC_AUTH_TOKEN`.